# Questions and answers: per-call records from MCP Inspector load tests

**The load-test summary gives percentiles. How do I get individual calls?**
Pass `--output <path>` along with `--load` in the MCP Inspector CLI. Each measured call becomes one line of NDJSON (newline-delimited JSON), which you can plot over time, bucket into your own histogram or join against server logs.

**Does the summary move into that file?**
No. It goes to stdout as usual.

**What does a failed call look like?**

```json
{"seq":18,"worker":0,"startMs":415.02,"latencyMs":30001.4,"outcome":"error","message":"Request timed out"}
```

This was call 18 of the run, made by worker 0, started 415.02 ms into the run.

**How do `error` and `tool_error` differ?**
An `outcome` of `error` carries the thrown message in `message`, as in the timeout above. `tool_error` is for a result in which the tool reported a failure, and `message` holds that result's text. A successful call has the outcome `ok`.

**Why are the `seq` values not sorted?**
`seq` is the run-wide call number, but lines are written as calls complete, so file order is completion order.

**My warm-up calls are missing. Is that a bug?**
It is intended. Calls made during a warm-up, the unmeasured period set with `--load-warmup`, are not written to the file.

**What changes in a stepped run?**
A stepped run works through consecutive stages at rising load levels. Its lines gain a `stage` field, and `startMs` is measured from the start of the stage instead of the start of the run.

**And in a scenario run?**
A run with `--load-scenario`, which mixes tool, resource and prompt calls by weight, adds a `step` field to each line.